Misrepresenting the evidence trail is considered worse than leaving a question open. For that reason, a table cell carrying `state: answered` alongside a mismatched quote is rated a more severe failure than a cell in the `unclear` or `needs_review` state. Claude is accordingly told to downgrade aggressively when a quote does not match. The rule appears in the normalization pass of the `/tabular-review` skill, which belongs to the corporate-legal plugin in the anthropics/claude-for-legal repository.